Execution responsibility splits Claude API tools into two kinds. If your application must run the call itself after Claude asks for it in a `tool_use` block, as with a custom `search_database` function, the tool is user-defined. If Anthropic's infrastructure does the running and your side executes nothing, the tool is server-side. The code execution tool belongs to that second group, so including its definition is all the application contributes.